The clinical-trial-protocol skill in Anthropic's GitHub repository anthropics/healthcare is a Claude Code skill that generates clinical trial protocols for medical devices or drugs. Its Step 4 reference file, `04-protocol-operations.md`, tells Claude to write three consecutive operational parts of the protocol: Section 10.7 Clinical Monitoring at about 40 lines, Section 10.8 Quality Assurance and Quality Control at about 40 lines, and Section 10.9 Data Handling and Record Keeping at about 60 lines. According to the skill's README, the protocols it produces are preliminary only, and professional consultation is required.